**Why a new agent can fix a role error on Amazon Bedrock**

Creating a Claude Managed Agents session on Amazon Bedrock (a beta API) can return a 400 error over the session's IAM role, even when that role is simply the one taken from the agent. Switching to a new agent is the remedy for one cause of this, because new agents do not carry the restriction. You cannot inspect the restriction, as it appears in no response. It is the agent's list of allowed roles, which must include the role the session runs as.